Priya runs IT for an engineering firm that already pays for Google Cloud, and she wants staff to use Claude on their desktops with inference going through the company's own cloud project. The deployment that fits is Claude Desktop on 3P configured for Google Cloud's Agent Platform, the service formerly called Vertex AI. IT administrators set it up so that the app uses Claude models on that platform.

Her first decision is how the app authenticates, and two questions settle it. Do her users have Google identities? Does she need per-user attribution in Cloud Audit Logs? The options are a service-account key, in-app Google sign-in, in-app Workforce Identity sign-in and a credential helper. An organization that already operates an LLM proxy uses the gateway provider instead of Google Cloud's Agent Platform.